Kepler tests every prompt change, model upgrade and context modification against thousands of cases before it goes to production. The startup's automated evaluation pipelines compare Claude's output with known-correct answers at every stage, checking both the structured plan and the final computed result. When a test fails, the Kepler team can trace whether the issue was in Claude's reasoning, in the context provided or in the downstream execution.